Neither AWS route, Amazon Bedrock or Claude Platform on AWS, offers Claude's speed-oriented option. A developer who needs it turns to the first-party Claude API, Microsoft Foundry or Vertex AI, and on Vertex AI must choose Claude Mythos 5.2 or Claude Fable 5.2. Claude Opus 5.6 should be treated as unsupported, on Vertex AI and elsewhere, unless the feature's docs page lists it there. The option is fast mode, and the page to check is Fast Mode.